Steps that Claude has abandoned linger on Oleg's progress screen, so the total never reaches completion. In a Claude Agent SDK session with the Task tools, a todo is removed through a `TaskUpdate` call with `status: "deleted"`. A tracker should respond by dropping that task from its map. For any other update, it ignores task IDs it does not know and applies the new `status` and `activeForm`, the label shown while a task is active. Oleg's TypeScript handler, where `tasks` is his map keyed by task ID:

```typescript
const taskId = input.taskId ?? input.id ?? input.task_id;
if (!taskId) return;
if (input.status === "deleted") {
  tasks.delete(taskId);
  return;
}
const task = tasks.get(taskId);
if (!task) return;
if (input.status) task.status = input.status;
const active = input.activeForm ?? input.active_form;
if (active) task.activeForm = active;
```

He redraws the display after either kind of change. Models lacking the Task tools by default need an opt-in such as `CLAUDE_CODE_ENABLE_TODO_TOOLS=1` in `env`.